**Locating the normative requirements for MCP client credentials**

Implementers who need the normative rules for userless authentication in the Model Context Protocol (MCP), meaning a client that authenticates with a client ID and secret or a signed JWT assertion, should read the full specification of the OAuth Client Credentials extension. On the `main` branch of the `modelcontextprotocol/ext-auth` GitHub repository, it sits under `specification/stable`, in a folder dated `2026-07-28`. The complete address is:

```
https://github.com/modelcontextprotocol/ext-auth/blob/main/specification/stable/oauth-client-credentials/2026-07-28/oauth-client-credentials.mdx
```